**I'm just tinkering on a weekend project and was eyeing the Aiven plugin for Claude. I assumed I'd have to pay from day one to try a managed database there. Is that right?**

Not according to the plugin's listing. The page for the Aiven plugin in the Claude marketplace on claude.com says that a free tier is available. It also makes a claim about speed, saying that services are up and running in minutes. The exact wording is "Free tier available, up and running in minutes." Both points are the listing's own claims, and they follow its description of the plugin as a way to deploy managed PostgreSQL, Kafka, OpenSearch, ClickHouse and other databases, streaming and apps through Aiven.